After a batch of files has been translated, a release coordinator named Ingrid needs to list every postponed choice, slow spot and deliberately copied defect without reading each file. The run1-toml Translation Rulebook in anthropics/code-migration-kit-with-claude-code, used for porting toml 0.10.2 from Python to TypeScript, makes that a text search.

It defines greppable markers in an exact format. `TODO(port):` marks a deferred decision, and `PERF(port):` marks code known to be slow. Amendment A2 later added a third, `BUG(port): <repro>`, for defects in the Python code that the port reproduces. In addition, every translated file must end with a status line:

```ts
// PORT STATUS: confidence=<high|medium|low> todos=<N>
```

Searching for the three markers gives Ingrid her list, and the last line of each file gives its confidence level and todo count.